**A confused first-timer writes**

*So I dropped in the "Link your Claude organization" button, and it points at `/claude/billing/link`. I've never written anything at that path. Was I supposed to?*

Your back end needs a route that starts the Linked billing approval, and the button's `href` has to point to it. `/claude/billing/link` is the value that Anthropic's sample uses to represent that route:

```html
<a class="claude-button" href="/claude/billing/link">
  <!-- Claude logo SVG -->
  Link your Claude organization
</a>
```

Either serve your approval-starting route at that path, or replace the `href` with the path where you do serve it. Linked billing is part of Claude Platform OAuth, which is prerelease beta software and might not be suitable for production use.